**Q: I'm new to this and about to write a parser for role permissions from the Claude API. What does each permission look like in the response?**

The List RBAC Role Permissions endpoint (`GET /v1/organizations/rbac_roles/{rbac_role_id}/permissions`) returns a `data` array of RBACRolePermission objects. Every object has three fields:

- `type` is the object type, always `"rbac_role_permission"`.
- `action` is a string naming the action that the permission grants on the resource.
- `resource` is an object describing what the permission applies to.

One item looks like this:

```json
{
  "action": "use",
  "resource": {
    "organization_id": "3c4f5e6d-7a8b-49c0-9d1e-2f3a4b5c6d7e",
    "type": "organization"
  },
  "type": "rbac_role_permission"
}
```

The `type` inside `resource` is a separate field that names the kind of resource. This endpoint is part of the RBAC Roles API, which only Claude Enterprise organizations can use.